**Claude keeps working while delegated tasks run**

Claude Code let Claude carry on with its own work during a delegated task, and be notified once that task was done, as the standard behavior from July 1, 2026. The capability had earlier been rolling out gradually, and version 2.1.198 made it the default. The change was that subagents now ran in the background.